**Counting the setup calls in a bulk onboarding script**

A dental-supply distributor is onboarding 200 clinics in one morning. For each clinic, the script creates three Claude Managed Agents resources: an agent, an environment, and a session. The developer figured that 200 clinics would fit comfortably under a limit of 300.

The arithmetic needs another look. In Claude Managed Agents, which is in beta, creating an agent, a session, or an environment all fall under the create-endpoint limit of 300 requests per minute for each organization. Three creates for 200 clinics make 600 requests, twice what one minute allows.

Spreading the run over at least two minutes fits the limit, and a slower pace leaves room for other create requests from the same organization. The organization's spend limits and usage-tier rate limits apply on top of this number.